**Q: My understanding is that the FedRAMP High authorization for Claude on Vertex AI covers fields like healthcare and law enforcement, for sensitive but unclassified data. Is that right?**

Yes. According to Anthropic's announcement of April 2, 2025, federal agencies can use Claude on Google Cloud's Vertex AI in environments authorized up to FedRAMP High. Anthropic named four areas: healthcare, law enforcement, finance, and emergency services. Agencies working in them can use Claude while maintaining compliance requirements for sensitive unclassified data, which matches your description. FedRAMP, the Federal Risk and Authorization Management Program, provides a standardized approach to security assessment for federal cloud services, and High is the upper bound Anthropic gave for these environments.